Right after a Saturday maintenance window, an engineer at a moving company wants the runbook's last step to print how the Claude organization's security settings stand. The step currently opens a spreadsheet that someone filled in last month.

The Security posture endpoint of the Compliance API on Claude Platform can replace that spreadsheet. A `GET` request to `/v1/compliance/organizations/{organization_id}/security_posture` evaluates the organization's security controls when the request is made and returns one entry per control, with fields such as `status`, `rating`, and `current_value`.

The entries cover most of the organization's security controls, so the runbook should not label the printout as the complete list. The Compliance API must be enabled, and the call needs a Compliance Access Key that covers the organization and holds the `read:compliance_org_data` or `read:org_audit` scope.